**Q: Honestly, why did MCP need an Events extension at all? What gap was it filling?**

SEP-3415 (created 2026-10-05) starts from the fact that the Model Context Protocol is request-driven: a user or model asks, and a server answers. Agents, however, increasingly have to act when nobody is asking, for example on a new email, a push to a repository or a production incident. Without Events, a client has just two ways to learn about server-side changes: polling, or holding a connection open. A server also has no standard way to describe what can be watched, which parameters apply, and what will be delivered. The Events extension, defined for protocol revision `2026-07-28` and later, addresses that gap.